Shared responsibility for a Claude Enterprise MCP tunnel is split between Anthropic and the organization. Anthropic's portion has three items:

- Restricting tunnel access so that only Anthropic can send requests
- Validating the organization's server certificate against its certificate authority (CA) before sending requests to the proxy
- Sending Claude's requests only to tunnels that the organization owns

Each MCP server must still authenticate its callers, and requiring OAuth there is the organization's job.